A junior banker tried to put investment funds into the same spreadsheet layout she used for operating companies, and columns such as revenue made little sense for them. She needs a layout suited to funds.

The buyer-list skill in the Investment Banking plugin of Anthropic's anthropics/financial-services repository gives financial sponsors, its term for private-equity and other financial buyers, a table of their own. It has six columns: Sponsor, Fund Size, Sector Focus, Portfolio Overlap, Recent Activity and Priority. Priority is marked A/B/C, the same scale that the skill uses for strategic buyers. The template is:

```
| Sponsor | Fund Size | Sector Focus | Portfolio Overlap | Recent Activity | Priority |
|---|---|---|---|---|---|
| | | | | | A/B/C |
```

She would fill in one row for each fund under consideration.